**Q: I've been burned before by rollouts that broke on day one. Can I check that Claude Desktop works with our cloud setup before employees ever see it?**

You can. Anthropic's June 22, 2026, announcement describes three checks that admins can run before rolling out Claude Desktop on AWS, Google Cloud, or Microsoft Foundry. The first is testing every connector, the links through which Claude reaches data such as Microsoft 365 mail and documents. The second is confirming which Claude models your provider serves. The third is verifying the connection itself. All three can be done ahead of rollout.